**Q: I just found the Claude Tag page in the platform.claude.com API docs. What does it actually cover?**

The beta Claude Tag reference at `/docs/en/api/beta/organization/claude_tag` on platform.claude.com defines object types. One group describes Claude Tag settings on Slack channels and workspaces, including `BetaClaudeTagSettings`, `BetaClaudeTagSettingsCreate`, `BetaClaudeTagSettingsUpdate`, `BetaClaudeTagGuestPolicy` and `BetaClaudeTagReplyMode`. A second group is made up of error-detail objects, and each of those carries an `error_code` string. `BetaClaudeTagWritesNotEnabledErrorDetails`, for instance, has the `error_code` value `"claude_tag_writes_not_enabled"`. Some error-detail objects add further fields, such as the `domain_id` string on `BetaDomainAlreadyExistsErrorDetails`.